**I've got immersive mode running in my Zoom App. I assume placing someone's video and placing an overlay image take the same position and size fields?**

They do. In the Layers API, the Zoom Apps SDK's API for immersive video layouts and camera overlays, both calls accept `x`, `y`, `width`, `height` and `zIndex`, as shown by the zoom-apps-sdk skill in the partner-built Zoom plugin from Anthropic's knowledge-work-plugins repository. They differ in what they draw: `zoomSdk.drawParticipant()` takes a `participantUUID` to position that participant's video feed, while `zoomSdk.drawImage()` takes `imageData`, such as the result of `canvas.toDataURL()`.

```javascript
await zoomSdk.drawParticipant({
  participantUUID: 'user-uuid',
  x: 0, y: 0, width: 640, height: 480, zIndex: 1
});

await zoomSdk.drawImage({
  imageData: canvas.toDataURL(),
  x: 0, y: 0, width: 1280, height: 720, zIndex: 0
});
```